A build engineer maintains a shell wrapper that launches Claude Code for her team. Over several months, two colleagues each added a flag to it, and now the wrapper exits with a complaint that two options clash.

The clash is between Claude Code's `--bg` flag and its `--print` flag (short form `-p`). They cannot be combined, and passing both produces this command-line error:

```
--bg and --print conflict
```

She fixes it by deciding which of the two flags the wrapper needs and deleting the other.

A second error involves the same flag. When Claude Code cannot determine whether `--bg` is meant as a flag or as ordinary text, it prints `Couldn't tell whether --bg is a flag or text here, so nothing was started`. Nothing ran in that case, so she has to make the command unambiguous and launch it again.